At a design agency, several account managers work with the same freelance illustrator. Luis, the workspace administrator, keeps a hand-edited spreadsheet of which colleague has marked which outsider as trusted for meetings, and it is always stale.

Those changes appear in the Claude API's compliance activity feed. `meeting_trusted_guest_added` records that a member added an external guest to their list of trusted guests for meetings, and `meeting_trusted_guest_removed` records that a member removed one. To list the additions:

```
GET /v1/compliance/activities?activity_types[]=meeting_trusted_guest_added
```

Both activity types carry `trusted_guest_id`, the guest's tagged ID, for example "mttg_01HX...". That ID is the same for every record of the same guest in the organization. When three account managers add the illustrator, all three records share one `trusted_guest_id`, and a later removal carries it too. Luis can group by that field to follow one guest's history.